**Q: What goes in an offer letter drafted with the hiring-screener skill?**

The hiring-screener skill in Anthropic's Small Business plugin specifies the contents in its onboarding reference. An offer letter states the role, the start date, the pay, the classification (employee or contractor, exempt or non-exempt), and the reporting line, meaning who the hire reports to. It also states any conditions on the offer. The skill names three such conditions: a background check, license verification, and a probation period.